An equity research tear sheet and an IB/M&A tear sheet produced for one company in the same session must show identical net debt, revenue, EBITDA, margins and growth rates, so Claude reuses retrieved values instead of re-querying or re-computing per report. Discrepancies are also reduced by taking pre-computed fields, such as net debt, EBITDA or free cash flow, straight from the S&P Global tools and deriving them by hand only when the tools omit them. Both requirements are Data Integrity Rules in the S&P Global plugin's tear-sheet skill in anthropics/financial-services.